`kubectl apply` installs of a Claude Enterprise MCP tunnel, Kustomize included, are removed with the Helm instructions wherever the tool has none of its own. The stop commands lose `helm uninstall` and the `&&` before it, as shown here for an install named `mcp-tunnel`:

```bash
kubectl -n mcp-tunnel scale deployment/mcp-tunnel --replicas=0
kubectl -n mcp-tunnel wait --for=delete pod --timeout=330s \
  -l app.kubernetes.io/instance=mcp-tunnel,app.kubernetes.io/component=gateway
```

After the pods are gone, delete the resources in this install's manifests from the cluster.